**When Claude's API answers with a 400 or a 503, does the PHP client hand me back an error object to inspect?**

It throws instead. The Anthropic PHP SDK raises a subclass of `Anthropic\Core\Exceptions\APIException` when the Claude API returns an error response (4xx or 5xx), and also when it can't connect to the API at all. Since `APIException` is the parent class, catching it covers both situations:

```php
try {
    $message = $client->messages->create(
        maxTokens: 1024,
        messages: [['role' => 'user', 'content' => 'Hello, Claude']],
        model: Model::CLAUDE_OPUS_5_6,
    );
} catch (\Anthropic\Core\Exceptions\APIException $e) {
    // connection failure, or a 4xx/5xx response
}
```

Some errors, 5xx responses among them, are retried up to two times by default.